Luis wrote a plugin for a sales operations team and has only ever tried it in his own setup, where he did all the development. His teammates work with Claude in other places than he does, and he assumes the automated checks at submission will catch any trouble there.

Those checks aren't a replacement for trying it himself. The Claude plugin directory's validation and scan check how a plugin is built, and they don't check whether it helps the people who install it. Before submitting, Luis should list every surface his users will use, meaning each place where they work with Claude, and load the plugin on each one to test how it loads there. This goes alongside the other pre-submission test, which compares the plugin's output on real prompts with what Claude produces without it.